A hobbyist programmer has written a small fix late at night, and his indentation and spacing look inconsistent beside the surrounding code. He wants to know which style the project expects and how to apply it without adjusting each line by hand.

The project is anthropics/anthropic-cli, the GitHub repository for `ant`, the official command-line interface for the Claude Platform. According to its CONTRIBUTING.md file, the repository uses the standard gofmt code formatter. Contributors run it through a script that the repository supplies:

```sh
$ ./scripts/format
```

Running `./scripts/format` is the documented way to format code in this repository, so the hobbyist uses it to bring his fix into gofmt's layout.